A retired engineer has a free afternoon with his granddaughter, who loves stories and has just begun learning to program. They would like to make something together with Claude but can't settle on what kind of thing to ask for.

Anthropic offered three starting ideas in its June 25, 2025 announcement about Claude artifacts, the shareable apps, tools and games that Claude creates from a description. They were a personalized storytelling app, a coding tutor that adjusts to different learning styles, and a creative writing assistant. The instruction for all three was the same: "Just describe your idea to Claude." No coding is needed, so the pair can pick the storytelling app or the coding tutor and explain to Claude in conversation what they want it to do.